**Q: We'd rather not allow all of Anthropic's AWS account in our organization policy. Is permitting `sts:AssumeRole` alone enough for EFS storage?**

Not alone. For Enterprise Frontier Safeguards (EFS, in beta) customer-owned storage on Amazon S3, an exception narrower than the account-wide one has to allow two calls:

- `sts:AssumeRole`
- `sts:SetSourceIdentity`

Both come from IAM roles in Anthropic's AWS account with names that start with `anthropic-storage-broker-` or `anthropic-review-broker-`, so cover both prefixes. Allowing those two calls should be enough, but Anthropic has seen **Test setup**, the Claude Console's check of your setup, pass only with the account-wide exception. **Test setup** also never tries the `review` role, so a pass doesn't show that `anthropic-review-broker-` is covered.